**Sizing an entire agent run on the Claude API**

An agent that searches, reads and edits over many tool turns sends many Claude API requests. Lowering `max_tokens` caps the thinking and text of each request one at a time, and it says nothing about the run as a whole. When the goal is a target for the complete loop, from the first request to the last, the setting to use is a task budget.